**"Found 2 matches" header breaks my tool response**

*Claude API, Messages endpoint. Tool result rejected. What's wrong here?*

```json
{
  "type": "tool_result",
  "tool_use_id": "toolu_01A09q90qw90lq917835lq9",
  "content": [
    { "type": "text", "text": "Found 2 matches:" },
    {
      "type": "search_result",
      "source": "https://docs.company.com/pricing",
      "title": "Pricing Plans",
      "content": [{ "type": "text", "text": "Starter costs $10 per user per month." }]
    }
  ]
}
```

The leading `text` block is the problem. A `tool_result` content array becomes single-type as soon as it holds one `search_result` block (a citable passage with a source and title): every other block must then be a `search_result` too. Any mix of types, like the one above, returns a validation error.

Drop the header line, or move it into the `content` array of one of the search results. Top-level user message content has no such restriction, which is why the same pairing works there.